# Worked Example: Is Priya Ready to Be an MCP Maintainer?

Priya has been a Member of the Model Context Protocol (MCP) project for five months and leads the work on one documentation area. She wants to become a Maintainer, the role on MCP's Contributor Ladder that stewards a named area such as an SDK, a tool, a docs area or a group.

**Time.** The role calls for six or more months as a Member with sustained contributions. Priya is a month short. Skipping that month would be an exception, which needs Core Maintainer approval with a written rationale. Waiting would not guarantee the role either, since ladder timelines are minimums and advancement is discretionary.

**Ownership.** A candidate must lead or own something concrete, and her documentation area qualifies.

**Knowledge.** She needs to know the roadmap, the design principles, and how her area is used in practice.

**Onboarding.** Security and governance onboarding has to be completed. Priya has not finished it, so this is a second open item.

**Loyalty.** As a Maintainer she must act for the project over the interests of any employer, including her own.

**Sponsor and approval.** One sponsor is enough, provided that person is a Maintainer or Core Maintainer. A fellow Member cannot fill that part. The decision belongs to the Core Maintainers, who provide project-wide technical leadership.

**Outcome if approved.** Priya would gain merge rights in the area she owns and a listing in `MAINTAINERS.md` in the `modelcontextprotocol/modelcontextprotocol` repository. She could sponsor Members, Maintainers and Specification Enhancement Proposals (SEPs), and she would be included in roadmap and prioritization discussions.